**Q: I'm reviewing the HTML that Claude for Manufacturing publishes for its Quality Register. Which color token goes with which status pill?**

The status pills reuse the plugin's existing semantic colors, and three tokens cover them in the Quality Register, the plugin's dashboard of NCRs (nonconformance write-ups):

- `--critical` marks an escape clock that is running, or a row that is overdue.
- `--warn` marks a row that is awaiting approval or blocked.
- `--good` marks a closed row.

A published dashboard in Claude for Manufacturing follows the same house style as the plugin's other pages, defined in `artifact-style.md`, and that rule allows no new palette. An NCR awaiting approval therefore gets `--warn`, and it gets `--good` once closed.